Run a query at 15:00 UTC for today's Claude Code metrics and anything newer than 14:00 UTC will be absent. The omission is deliberate. To make sure cursor-based pagination yields consistent results, the Claude Code Analytics API (part of Anthropic's Admin API) holds back all data that is less than an hour old. A script that needs a day's final hour of activity should allow for this window before requesting that date.